The output template of the Common Room plugin's call-prep skill has sections for Meeting Context, Company Snapshot (4–6 bullets), Attendee Profiles (3–4 bullets each), Signal Highlights (top 3 signals), Talking Points, Likely Topics / Objections and Recommended Call Outcome. Only sections with real data are included. The skill tells Claude never to invent deal context, meaning proposals, competitor comparisons, pricing, trial terms or objections that a tool call didn't return. With sparse data (few properties, no activity, null `sparkSummary`), it shows only what was returned plus web findings, lists what's missing and says what it can look up next.